**Q: My subagent clearly read its script's output, but the primary thread heard nothing for a while, and then I saw one model request that I can't account for. What's going on?**

Both effects come from how subagents work with async tools in Claude Managed Agents (beta, header `managed-agents-2026-04-01`). A subagent's final reply to the primary thread is held until the subagent's turn ends. The subagent can send a message before that point, but the final reply waits.

A subagent can also read a script's output and then wait without replying at all. In that case the server can remind it to reply. The reminder happens once, and it adds a model request, which is the likely cause of the extra one you saw.